**Q: We invented an audience string that nothing else uses. Isn't that specific enough to be the whole match for an Anthropic federation rule?**

Anthropic rejects it regardless of how unique the string is. In Workload Identity Federation, a rule's `match` block (the conditions an incoming JWT must meet) can't contain only `audience`. Set at least one of `subject_prefix`, `claims` or `condition` too. The requirement guards against rules that accept every token from an issuer.

```json
{
  "match": {
    "audience": "inventory-claude-access",
    "subject_prefix": "inventory-sync"
  }
}
```

The `audience` matcher passes when the JWT `aud` claim contains that exact string. If `aud` is an array, one exactly matching element is sufficient.